**Q: Resent the request, same schema enforcement stop from Claude. What do I inspect next?**

Compare the prompt with the schema. A second `schema_enforcement_failed`, the stop reason that models later than Claude 5.5 can return when structured output doesn't match the schema, is the cue to check that both ask for the same keys and the same values. Suppose the prompt tells Claude to return `customer`, while the schema requires `name` and sets `additionalProperties` to `false`. The keys disagree. Values can disagree in the same way, such as a prompt that requests a category missing from the schema's enum. If prompt and schema already agree, log the request or pass it to a person instead of dropping it.